**The Amazon Bedrock console and permission policy values**

The Amazon Bedrock console sets its own permission policy values when you create an agent in it with Claude Managed Agents (beta on Bedrock). Read such agents back to learn what they were given. The field to inspect on each toolset is `default_config.permission_policy`, written `defaultConfig.permissionPolicy` in Java and PHP and `DefaultConfig.PermissionPolicy` in C# and Go. For agents that you manage by request, the same field appears in the response to creating or updating the agent.